A gateway-wide policy or a provider can add to what a new NVIDIA OpenShell sandbox is allowed, so proving the policy file alone is not enough. The openshell-policy reference for Claude Managed Agents proves twice against base plus ceiling (the signed maximum of network access). If base plus starting grants fails beforehand, there is no sandbox and the session waits on its first tool call. If the gateway's reported policy fails afterwards, the worker never starts and the sandbox is stopped, since a replacement would be identical. The earlier proof is `prepare`; the later one is `verify-sandbox`.